**Q: My prompt tweak beat the baseline on two eval runs in a row. Safe to ship?**

Rerun it fresh first. In Anthropic's searches on tau2-bench retail with the Claude API skill's `hillclimb` command, two prompt edits looked good on two runs and then faded. The first, on Claude Sonnet 5 at `low` effort, scored 79.8% on two runs and 74.3% on three fresh ones. In the second search, which started from Claude Sonnet 5 at the default effort, an accuracy edit also scored 79.8% on two runs, then 73.7% on three fresh runs, and was reverted. Noise was large on the 57 held-out tasks: identical runs of a starting configuration differed by up to 5 tasks.